**Textbook passage: layered limits on a search tool**

In Claude Managed Agents, the hosts that `web_search` and `web_fetch` can reach may be narrowed at three levels: the tool, the environment and the organization. A single search entry makes the layers concrete. It sits in the `configs` array of the built-in toolset `agent_toolset_20260401`:

```json
{
  "type": "web_search",
  "name": "web_search",
  "enabled": true,
  "allowed_domains": ["docs.example.com", "arxiv.org"],
  "user_location": { "type": "approximate", "country": "US", "timezone": "America/Los_Angeles" }
}
```

The first layer appears in the entry itself. Its `allowed_domains` list (a `blocked_domains` list is the alternative) confines this tool to two hosts.

The second layer is the environment's `allowed_hosts`, which counts only under `limited` networking. There, `arxiv.org` has to match `allowed_hosts` before search results from it can appear. Adding it carries a cost: a host listed so that a web tool can use it becomes reachable from the sandbox too.

The third layer is the organization's domain restrictions. Where they are set, search returns only results that both the organization's list and the tool's own list allow.

Observing these limits is harder for search than for fetch. When a result falls outside the search tool's domain list, it is silently omitted, and the agent receives the remaining results with no error. `web_fetch` behaves differently, returning an error result to the agent for a URL outside its list. A developer who wonders why `arxiv.org` never shows up in an agent's searches should therefore compare the host against all three layers directly.